**Q: Is `mcp.fetch_duration_ms` in Claude for M365 traces the latency of a single HTTP call? Sometimes it's near zero or missing.**

It can span more than one call. On the `agent.query` span (the root span of each user turn in the OpenTelemetry audit trail), `mcp.fetch_duration_ms` is the time in milliseconds the add-in spent reading the list of the user's Claude account connectors. The list is read in pages of up to 100 connectors, so the time can cover several requests.

The odd values follow `mcp.fetch_status`, which records how that reading ended. With `no_auth` (no Claude sign-in token), the duration is about 0 because no request is sent. With `not_attempted`, the attribute is absent.